**Q: I'm new to writing plugins. What do I tell users about installing my slash command, and where would their settings go?**

The README template in the command-development skill of Anthropic's plugin-dev plugin covers both. Its Installation section says which plugin the Claude Code command belongs to and shows how to install that plugin:

```
/plugin install plugin-name
```

Its Configuration section describes an optional file at `.claude/command-name.local.md`. Settings in that file are written as YAML frontmatter, meaning key-value pairs between two `---` lines:

```markdown
---
default_arg: value
enable_feature: true
---
```

The names `plugin-name` and `command-name` are placeholders for your own plugin and command.